A file or detail given to Claude in one chat of a classic project is not shared as context with the project's other chats. To make a document, text file or code snippet available in every chat of the project, add it with the "+" button on the right side of the project's main page. That space is the project knowledge base, and whatever is uploaded there is used throughout the project.